**Lab exercise: script the whole Google Cloud side of Claude CMEK in Bash**

In this exercise you prepare a customer-managed encryption key (CMEK) for Claude using the gcloud CLI and Google Cloud KMS. Fill in the variables, then run the script. `ORG_UUID` is your Anthropic organization ID in lowercase, without the `org_` prefix.

```bash
PROJECT=<your-project-id>
REGION=us-east5
RING=<your-keyring-name>
KEY=<your-key-name>
ORG_UUID=<ORGANIZATION_UUID>
SA=anthropic-cmek-client-us@gcp-anthropic-cmek-clients.iam.gserviceaccount.com

gcloud kms keyrings create "$RING" \
  --project="$PROJECT" --location="$REGION"

gcloud kms keys create "$KEY" \
  --project="$PROJECT" --location="$REGION" --keyring="$RING" \
  --purpose=encryption --protection-level=hsm \
  --labels="anthropic-org-${ORG_UUID}=true"

for ROLE in roles/cloudkms.cryptoKeyEncrypterDecrypter roles/cloudkms.viewer; do
  gcloud kms keys add-iam-policy-binding "$KEY" \
    --project="$PROJECT" --location="$REGION" --keyring="$RING" \
    --member="serviceAccount:${SA}" --role="$ROLE"
done

gcloud kms keys describe "$KEY" \
  --project="$PROJECT" --location="$REGION" --keyring="$RING" \
  --format="value(name)"
```

**Exercise 1. Your team already has a key ring it wants to reuse. What changes?**
Remove the `gcloud kms keyrings create` command and set `RING` to the existing ring's name. That command is only for the case where there is no ring to reuse.

**Exercise 2. How would you get software protection?**
Delete `--protection-level=hsm` from the `gcloud kms keys create` command. Anthropic strongly recommends HSM protection, so the script keeps the flag.

**Exercise 3. Why does the loop run twice?**
Anthropic's service account needs two roles on the key, and each `add-iam-policy-binding` command here grants one. The first pass grants `roles/cloudkms.cryptoKeyEncrypterDecrypter` and the second grants `roles/cloudkms.viewer`. The value of `SA` must be the address shown, never one that arrived by email or chat.

**Exercise 4. Is `us-east5` mandatory?**
No. Every Cloud KMS location works. For the lowest latency, pick `us-east5` or `us-central1`.

**Exercise 5. What does the last command print?**
It prints the key's full resource name, which the person who adds the key in Claude will need.